**Q: We ship plugins that bundle MCP servers to our Claude Desktop on 3P fleet. Can I stop users from deciding for themselves which of those tools need approval?**

Yes. The managed-configuration key for this in Claude Desktop on 3P is `orgPluginSettings`, labelled "Organization plugin settings" in the app. It is an array of objects that locks tool permissions on the MCP servers that plugins provide, and it has been available since version 1.8089.0.

Plan the order of the rollout carefully. Update every device first and push the key afterwards. A device still running an older version ignores the whole list and enforces no locks, so that device would be running the plugin tools without your policy until it is updated.